**Irreversible GitHub tools and the catch-all rule in Claude Desktop**

Seven tools of the local GitHub connector count as irreversible: `delete_repository`, `delete_file`, `merge_pull_request`, `pull_request_review_write`, `push_files`, `create_or_update_file`, and `actions_run_trigger`. In Claude Desktop on third-party inference, a user may grant any of them an approval lasting the rest of a task, and an admin removes that option by setting the tool to `ask` in the entry's `toolPolicy`. All seven fall outside the broadest wildcard an admin can write there, an `allow` for `"*"`.